An empty capture, in preserved-thinking testing on the Claude API, is a set of recorded requests with no thinking blocks to replay and so nothing for the API to verify. It has three causes. The first request of any conversation replays nothing by definition. An adaptive-thinking model may answer a short turn with no thinking block at all, which Claude Fable 5.1 at its default effort often does. Finally, the harness, meaning the application code that builds requests, may strip thinking before sending.